**I'm curious about how staff reacted, beyond the numbers. Did anyone at Prosper Global have worries about Claude during the pilot?**

The reaction that Nayid Orozco, AI Solutions and Delivery Manager at the humanitarian organization Prosper Global, singled out was a worry about losing access. In Claude's customer story on Prosper Global, he recalled a colleague in monitoring, evaluation, and learning (MEL) saying their biggest worry was that Claude might go away after the pilot. Orozco called it "the reaction that stuck with me" and read it as a sign of adoption: "When the loudest complaint is fear of losing the tool, that tells you something about how embedded it had become."